Crossword clues at a puzzle publisher come from one Claude model, which asks another for hints on difficult themes. An internal panel prints those hints for the editors. The developer would like newer hints while leaving the clue writer exactly as it is.

This is possible with the advisor tool (beta) in the Messages API. The clue writer is the executor and can stay on its current model. Only the `model` in the advisor tool definition changes, to `claude-fable-5-2`, a value that every executor model accepts.

The editors' panel needs attention first. Advice from a Claude Fable 5.2 advisor is returned encrypted, so any code that reads the advice text has to account for that result before the switch. Because the advisor's `model` is part of `tools`, the publisher should apply the change to new conversations.